Before Claude Tag can reach Salesforce, Claude needs a credential of its own, and that work starts on the Salesforce side. Two settings matter: the client credentials flow must be turned on, and the run-as user, the account under which Claude's calls land, must be a dedicated integration user. Both are configured on an app that the admin builds in Salesforce, which can be either a connected app or an External Client App.